**Q: Does `thinking: {"type": "disabled"}` work in every Claude Haiku 5.5 request, or is there a catch?**

There's a condition. This setting turns thinking off on Claude Haiku 5.5 at `high` effort or below:

```
thinking: {"type": "disabled"}
```

Without it, Claude Haiku 5.5 uses adaptive thinking, which is on by default and lets the model determine when and how much to think. Consider why you want it off, though. If the goal is quicker responses or a lower bill, the effort parameter is the better lever: setting `effort` is how you trade response quality against speed and cost on this model. It is optional, so requests that don't set it need no change.